**Zoom App sessions keep breaking, no error shown. Cause?**

Check your cookie settings first. A Zoom App is a web app that runs in Zoom's embedded browser, and according to the zoom-apps-sdk skill in the partner-built Zoom plugin for Claude, that browser requires cookies to be set with both `SameSite=None` and `Secure=true`.

The skill warns that without this configuration, sessions break silently, which fits what you describe: nothing visible tells you that the cookie is the problem. Set both attributes on your app's cookies, since the requirement covers the two together. The skill's `concepts/security.md` page covers cookie security along with OWASP headers, CSP, PKCE and token storage.